**Route handler is in place. What's left to plug on the driver side?**

A Playwright `context.route` hook in a driver for Claude's beta browser toolset (Python or TypeScript SDK) misses three kinds of traffic. Block service workers. Check WebSocket handshakes and redirect hops with a hook that sees them.

WebSocket URLs need converting first. Anthropic's example check, `is_allowed()` (TypeScript: `isAllowed()`), accepts only `http` and `https` URLs on listed hosts, plus `about:blank`, so it refuses `ws://` and `wss://`. Change `ws://` to `http://` and `wss://` to `https://` before calling it:

```python
def ws_allowed(url: str) -> bool:
    if url.startswith("wss://"):
        url = "https://" + url[len("wss://"):]
    elif url.startswith("ws://"):
        url = "http://" + url[len("ws://"):]
    return is_allowed(url)  # your URL policy's check
```